When an app is built on a server-side rendering (SSR) framework, two rules apply to the Zoom UI Toolkit, a prebuilt UI for the Video SDK: load the toolkit on the client side, and clean it up when it unmounts. These rules are conditional on using an SSR framework. They come from the UI Toolkit 5-Minute Preflight Runbook in the partner-built Zoom plugin for Claude, hosted in the anthropics/knowledge-work-plugins repository.